**No `delete` for federation issuers or federation rules in Python**

Someone looking for a way to delete a federation issuer or a federation rule in the Anthropic Python SDK will not find a `delete` method on either beta resource. What both resources offer is archiving, done with a POST to the object's path plus `/archive`: /v1/organizations/federation_issuers/{federation_issuer_id}/archive for an issuer and /v1/organizations/federation_rules/{federation_rule_id}/archive for a rule. The method is named `archive` on `client.beta.organization.federation.issuers` and on `client.beta.organization.federation.rules`, and it takes the object's ID.

```python
federation = client.beta.organization.federation
federation.rules.archive(federation_rule_id)
federation.issuers.archive(federation_issuer_id)
```